# How to set up, deploy and test the claude-quickstarts Modal demo

These steps run managed-agent sessions in Modal Sandboxes using the demo in anthropics/claude-quickstarts.

**1. Install the prerequisites.** You need Python 3.12, `pip install modal` and `modal setup`, the `ant` CLI 2.0 or later, and `jq`. Run `ant auth login` once, or export `ANTHROPIC_API_KEY` in your shell.

**2. Create the agent and environment.** From `managed-agents/self-hosted-sandboxes/webhook-demo/`:

```sh
ant apply .
jq -r '.resources["./environments/webhook-demo.yaml"].id' claude-lock.json
```

`ant apply` shows a plan, and after approval creates the demo agent and the self-hosted environment. The second command prints the `env_...` ID. Mint a key for that environment in the Console under Environments -> the environment -> Keys.

**3. Deploy from the `modal/` directory.**

```sh
modal secret create self-hosted-sandboxes-secrets \
    ANTHROPIC_WEBHOOK_SECRET=placeholder \
    ANTHROPIC_ENVIRONMENT_ID='env_...' \
    ANTHROPIC_ENVIRONMENT_KEY='sk-ant-oat...'
modal deploy modal_sandbox_webhook.py
```

**4. Register the webhook.** Take the printed `*.modal.run` URL to the Console (Manage -> Webhooks) and register it for `session.status_run_started`, in the same workspace as the environment. Copy the `whsec_...` secret that is issued, then repeat the `modal secret create` command with that value and `--force`.

**5. Start a test session**, also from `modal/`:

```sh
lock=../webhook-demo/claude-lock.json
agent=$(jq -r '.resources["./agents/webhook-demo.md"].id' "$lock")
environment=$(jq -r '.resources["./environments/webhook-demo.yaml"].id' "$lock")
ant beta:sessions create --agent "$agent" --environment-id "$environment" \
  --initial-event '{type: user.message, content: [{type: text, text: "Which tools do you have? Try each one."}]}'
modal app logs self-hosted-sandboxes
```

The app logs show the `[webhook]` lines. For the Sandbox's own `[runner]` output, open the Modal dashboard under Apps -> self-hosted-sandboxes -> Sandboxes.